Text from a shared Claude conversation can end up on sites that Anthropic doesn't control. A viewer might repost it, copy it, or take a screenshot, and an archive or scraping service run by a third party might keep its own version. The "noindex" instruction, which tells search engines to leave the original page out of results, has no hold over such saved versions. These risks apply to chats shared by public link on Free, Pro, Max, and Ultra plans.